**I'm a member on a Claude Enterprise plan and our owner allows personal exports. What will I actually get, and will it still be useful if I leave?**

On Team and Enterprise plans, once an owner turns on "Allow members to export their own data", your export holds your own chats and links to artifacts you own. The contents of files you uploaded aren't included, and there's no separate Claude Meetings (beta) folder in it yet.

Leaving matters for the artifacts. They appear in the export as links, and you may not be able to open those links after you've left the organization, so a list of links isn't the same as having copies.